# The environment of the `claude-security` command

The Claude Security plugin for Claude Code supplies a shell command named `claude-security` for scanning a repository for vulnerabilities. Its behavior depends on a sandbox, on Claude Code's auto mode, and on the options you pass.

The sandbox is the plugin's own, and it runs only on Linux. It requires kernel 5.19 or later on x86-64 or arm64, Python 3.10 or later, and a user other than root. Ubuntu 24.04 and later also need `--sudo`, an option that sets up the sandbox with `sudo`. A system that falls short of these requirements runs the scan in a Claude Code session instead.

Some configuration does not reach the command. It doesn't load the repository's `.claude/` settings or hooks, so deny rules written there are not enforced. Server-managed settings from your organization don't apply in the sandbox either. If you turn the sandbox off with `--no-sandbox`, the scan runs in auto mode with your user's access.

Auto mode is a requirement: the command runs in it and stops when it isn't available. If your Claude Code model doesn't support auto mode, pass `--model` with one that does. For any other cause, the remedy is a scan in a session.

The sandboxed forms below are run in the repository, with `<provider>` standing for `anthropic`, `bedrock`, `vertex`, or `foundry`:

```bash
claude-security --provider <provider>
claude-security --provider <provider> --changes
claude-security --provider <provider> --tui
claude-security --help
```

The first scans the codebase and the second scans the current branch's changes. The third shows a full-screen view, which needs Node.js 18 or later, and the last lists the other options.